A junior developer at a language school inherits an old Zoom integration and is also asked to build a new one. The permission names in the old app look different from those offered for the new app, and he wonders whether one set is wrong. Neither is. The Zoom plugin's zoom-oauth skill, in anthropics/knowledge-work-plugins, explains that Zoom OAuth has two types of scopes, the permissions an app requests. Classic scopes are the legacy kind, organized into user, admin and master levels, and they belong to previously created apps like the one he inherited. Granular scopes are the new, fine-grained kind meant for new apps, and they can be marked optional so that users decide whether to grant them. His new app should use granular scopes.